Giving each consideration of a complex task its own model call generally improves how AI models perform, according to Anthropic's "Building Effective AI Agents" guide, because every aspect then receives focused attention. Speed and confidence are the guide's stated reasons for splitting work this way: subtasks that can run at the same time finish faster, and several perspectives yield results with higher confidence. When either condition holds, the guide advises using parallelization, its parallel workflow pattern.